Tool Execution Errors, as defined by the specification text in the Model Context Protocol (MCP) proposal SEP-1303 (created 2025-08-05), are reported in tool results with `isError: true`. They cover API failures, input validation errors and business logic errors. A result for a rejected departure date looks like this:

```json
"result": {
  "content": [
    {
      "type": "text",
      "text": "Dates must be in the future. Current date is 08/08/2025"
    }
  ],
  "isError": true
}
```

The proposal is Final and historical; the current MCP specification is authoritative.